**How to Scope a Reconciliation Job Beside Managed Agents Webhooks**

A reconciliation job periodically lists or fetches Claude Managed Agents resources and corrects the application's local records. Webhooks, the POST notifications Anthropic sends on state changes, are not a durable log, so an application that must observe every transition needs such a job. Scope it in three steps.

**Step 1: Write down how an event can vanish.** There are three permanent losses. The event's type had no subscriber when it was emitted. The endpoint was disabled at that time. The event's last delivery attempt failed. Each leaves a change on the platform that the application never heard about, so the job should cover every resource type whose transitions matter, including those that have a subscription.

**Step 2: Add an on-demand run for recovery.** An auto-disabled endpoint can be re-enabled in the Console, whether the cause was a redirect, a non-public IP address or sustained failure. Nothing emitted in the interval is sent afterward. Make "run reconciliation" the action that follows "re-enable".

**Step 3: Separate the objects that never send anything.** Individual memories, memory versions and an environment's self-hosted work items emit no webhook events under any subscription. For these, a silent endpoint carries no information. The missing `memory_store.updated` type is intentional, so an edit to a memory inside a store produces no notification at the store level either. Track per-memory changes by polling the memory-versions endpoints.

The result is two lists: resources where the job repairs occasional gaps, and objects that webhooks never cover. Choose the memory polling interval by how fresh the data has to be, since no push will arrive sooner.